**Effort on Claude models: what it changes about latency**

Effort is the Claude API setting that governs how much work a Claude model does on a request. In concrete terms, it sets how many tokens the model spends. Those tokens fall into three groups: thinking, reply text and tool calls. The split among the three is not fixed, and it differs from one model to another. When the model runs inside an agent loop, where an application calls it repeatedly until a task is done, the effort level usually changes how many calls the task takes as well.

A lower level gives up some capability in exchange for fewer tokens. Because a model writes output tokens one at a time, fewer tokens make each call finish sooner. The rate of writing, called output speed, stays about where it was. Lower effort therefore shortens the wait by reducing the amount written, and it should not be expected to make text stream faster.

Claude models do not share a single default effort level. Code that leaves effort unset can run at one level on one model and a different level on another, so an application should state the level it wants explicitly.

The same reasoning shapes how levels are tested. A sweep, meaning a run of the same eval at several effort levels, should include only the levels that the model accepts together with the `thinking` setting the code actually sends. It should also reach above the model's default, and not stop at the levels below it. Since effort affects call counts as well as tokens per call, only a measurement on the eval shows which level serves a given workload.